A graduate student suspects that something in her Claude Code setup is broken. She would like to see the problems clearly and get help repairing them.

The `/doctor` command reports issues, and Claude Code 2.1.105 improved its layout with status icons. That release also added a shortcut on the screen: pressing `f` has Claude fix the reported issues. She runs the command, reads the icons, and presses `f`.

```
/doctor
```

Later, her labmate's notes mention `/proactive`, while she only knows `/loop`, and she asks whether these are different features. They are the same command. Claude Code 2.1.105 made `/proactive` an alias for `/loop`, meaning a second name for it, so she can type either one and get the same result.